Many email configurations for self-hosted Claude Managed Agents have no port line, and they are still complete:

```yaml
mail:
  host: smtp.example.com
  from: cma-server@example.com
  recipients:
    - alerts@example.com
```

With these settings, the server connects to `smtp.example.com` on port `587`, which it must be able to reach directly. No other email setting gets a value automatically in this way. The number comes from the default of `mail.port`, which needs to be set only when the SMTP server uses a different port.